**The shell counterpart of the session resources endpoint**

A developer working in a shell can see which repositories a Claude Managed Agents (beta) session has attached, along with their resource IDs, without writing SDK code. Over REST, that information comes from `GET /v1/sessions/{session_id}/resources`. The CLI command that maps to this endpoint is `ant beta:sessions:resources list`.